**Q: So my plugin has a code-review slash command for Claude Code, and I'm wondering how people searching a marketplace for "audit" or "security" would ever stumble on it. Any suggested trick?**

Add searchable keywords to the command file. The marketplace guide in the command-development skill of the plugin-dev plugin suggests listing them in an HTML comment, with the stated aim of helping users discover the command when they search the marketplace for related functionality. Its example, which contains both of the terms you mention, is this comment:

```markdown
<!--
KEYWORDS: security, code-review, quality, validation, audit

These keywords help users discover this command when searching
for related functionality in the marketplace.
-->
```